A trainer onboarding new research associates wants to show them how a valuation write-up can be laid out. The DCF (discounted cash flow) command in the financial-analysis plugin of Anthropic's anthropics/financial-services repository includes an example output summary, filled with placeholder and sample figures, in four parts.

Comparable Companies Analysis lists the peer group plus median EV/EBITDA and EV/Revenue with ranges. DCF Valuation (Base Case) gives implied share price, current price and implied upside. Valuation Cross-Check compares implied multiples with peers, as in these sample lines, where EV is enterprise value, EBITDA is earnings before interest, taxes, depreciation and amortization, and P/E is price to earnings:

```
- DCF Implied EV/EBITDA: 13.2x (vs peer median 12.5x)
- DCF Implied P/E: 22.4x (vs peer median 20.1x)
- Terminal Value: 62% of EV (within normal range)
```

Key Assumptions covers revenue CAGR (compound annual growth rate), terminal EBITDA margin, WACC (weighted average cost of capital) and terminal growth.